# Code review: a managed settings file for Claude Code

An administrator proposed this managed policy, aiming to ban `bypassPermissions` mode (which runs everything without asking) and require Bash sandboxing on Linux machines:

```json
{
  "permissions": {
    "disableBypassPermissionsMode": true
  },
  "skipAutoPermissionPrompt": true,
  "sandbox": {
    "enabled": true
  }
}
```

**Wrong type.** `permissions.disableBypassPermissionsMode` isn't a Boolean. Its only value is the string `"disable"`, and it is unset by default. Managed settings are the typical place for it, although any settings file can hold it. Once corrected, Claude Code disregards `--dangerously-skip-permissions` and starts the session in another mode, such as the one in `permissions.defaultMode`.

**Harmless leftover.** `skipAutoPermissionPrompt` has no effect in v2.1.353 and later, but the key is still accepted and can stay. On v2.1.352 or earlier, `true` in user or managed settings skips the one-time terminal notice shown after auto mode is turned on.

**Gap in enforcement.** On Linux and WSL2 the sandbox depends on `bubblewrap` and `socat`. If it can't start, commands run unsandboxed despite `"enabled": true`. Adding `failIfUnavailable` makes Claude Code exit with an error when the startup check for platform support and dependencies fails. An Anthropic-hosted environment is an exception, where Claude Code can start anyway and run commands unsandboxed.

**What developers can still change.** Managed values for `enabled` and `failIfUnavailable` apply. Array keys are merged across the settings scopes a session loads, so developers can append entries. Managed-only locks exist to limit that.

Revised `managed-settings.json`:

```json
{
  "permissions": {
    "disableBypassPermissionsMode": "disable"
  },
  "skipAutoPermissionPrompt": true,
  "sandbox": {
    "enabled": true,
    "failIfUnavailable": true
  }
}
```